Exercise 3 of the ramp onboarding skill, in Anthropic's legal-clinic plugin (anthropics/claude-for-legal), is a research roadmap. The student runs:

```
/research-start "habitability defense to eviction in [state]"
```

The output lists statutes, case law areas and search terms, and none of its citations are verified, on purpose. The student picks one statute from the roadmap and explains how to verify that it is current and applies. The point, per the skill, is that `/research-start` is a starting place, not a citation, and the student still does the research.